**`execution_identity` in Amazon Bedrock sessions**

`execution_identity` names the IAM role, in your account, that a Claude Managed Agents session on Amazon Bedrock (beta) runs as. It is distinct from the execution role of the sandbox that `environment_id` points to. The field has an older name, the top-level `role_arn`; new code uses `execution_identity`, and a request that holds both fails with a 400 error.

```json
{
  "agent": "<agent ID>",
  "environment_id": "<sandbox ARN>",
  "execution_identity": {"type": "aws_role", "role_arn": "<role ARN>"}
}
```